**Generating an Agent Skill without domain context**

Asking an LLM to write an Agent Skill with no domain-specific context is a common pitfall for skill creators. The model has only its general training knowledge to draw on, so it produces vague, generic procedures such as "handle errors appropriately" or "follow best practices for authentication." What goes missing is the material that makes a skill valuable in the first place: specific API patterns, edge cases and project conventions.